A project coordinator's map of her team's work has become a tangle. She wants related items near each other, a few distractions out of sight, and a way to start over. In playgrounds built from the concept-map template of the playground skill (from the Playground plugin in Anthropic's repository anthropics/claude-plugins-official), each wish has a control. A playground is a self-contained interactive HTML file, and here its concepts appear as nodes on a canvas. Users arrange nodes by dragging them, so that the spatial layout reflects their mental model. A toggle or checkbox per node hides or shows that concept. Action buttons cover the rest: auto-layout, which is force-directed, plus clear edges and reset. She can drag by hand, untick the distracting nodes, or press reset.